Before trusting any automated reader with payer agreements, a revenue analyst wants to know whether it was tested on contracts that hide their meaning. Some of his agreements say "carrying charge" where others say "late fee", and many have been amended several times. The authors of the contracts skill in Anthropic's Claude for Healthcare plugin measure every candidate extraction model on two adversarial corpora, with the same rubric and verified answer keys. The first tests paraphrase recall, meaning what a keyword reader misses: facts written as "carrying charge" instead of "late fee", defined-term indirection, and negation traps. The second tests amendment-chain resolution, which asks whether the answer asserts a superseded term as current. The skill's README reports both scores for each model it measured.